**Field names from a JSON example don't line up**

Working from a teammate's JSON sample, a Ruby developer at a drone survey company looks for `methods` on one of Claude's network rules and doesn't get the list he expects. A Rust colleague has similar trouble with `match`.

Several SDKs rename fields of a Claude Tag domain entry, the rule that allows or blocks requests for a Bundle in the Claude Tag API (beta, Claude Enterprise organizations only):

| API field | SDK names |
| --- | --- |
| `methods` | Ruby `http_methods`; C#, Go `Methods` |
| `match` | Rust `request_match`; C#, Go `Match` |
| `action` | C#, Go `Action` |
| `read_only` | Java, PHP `readOnly`; C#, Go `ReadOnly` |

The Ruby code therefore uses `http_methods`, and the Rust code uses `request_match`. The update rules apply under either name: omitted fields keep their values, and a list that is sent replaces the stored list.